Quality Supervisor is a plugin listed in the Claude marketplace at claude.com/marketplace/plugins/quality-supervisor. Its listing describes it as "Agentic QA quality-intelligence for Qase," where QA means quality assurance. The plugin is driven through the Qase MCP server, and Qase remains the system of record for the work. In practice, its analyses concern a Qase project's test cases, test runs, milestones and test plans.